**How to build request parameters per destination in Python**

Server-side fallback is set through the `fallbacks` request field: when a request is refused, the API tries it on another model and returns a single response. The feature is in beta on the Claude API and on Claude Models on Google Cloud (Anthropic managed). It isn't offered for batch requests or on Microsoft Foundry, so an application with several destinations should decide in one place whether the field goes out.

```python
NO_SERVER_SIDE_FALLBACK = {"batch", "microsoft_foundry"}  # the app's own labels

def params_for(destination, params):
    params = dict(params)
    if destination in NO_SERVER_SIDE_FALLBACK:
        params.pop("fallbacks", None)
    else:
        params["fallbacks"] = "default"
    return params
```

1. **Strip the field for both unsupported destinations.** Batch requests and Microsoft Foundry requests each answer `fallbacks` with a 400 `invalid_request_error`. Refusals on those paths have to be retried without the parameter.
2. **Run every batch item through the function.** If one request keeps `fallbacks`, the whole batch is rejected, valid items included. With the field removed, retry refused batch requests as a separate step.
3. **Send `server-side-fallback-2026-07-01` with `"default"`.** The older `server-side-fallback-2026-06-01` beta doesn't accept that value.
4. **Tie the beta to the conversation, not to the field.** After a `fallback` content block enters the message history, each later request of that conversation needs the `server-side-fallback` beta. Without it, the API returns a 400 `invalid_request_error`:

```text
messages.{i}.content.{j}: Input tag 'fallback' found using 'type' does not match any of the expected tags: {tags}
```